**Halt the refresh job: two customers, two outcomes**

Take two customers of a Linked billing app (beta on the Claude API) whose tokens ran in a workspace that was archived before the move away from it finished. The one with no refresh token loses a working access token within minutes but remains linked after a replacement workspace is selected. The one holding a refresh token sees `invalid_grant` until that selection, and afterward a refresh ends the connection. Refreshes must therefore stop immediately whenever an app's earlier default workspace is archived too soon.